`anthropic.Anthropic` is the client class from Anthropic's Python SDK that the Claude Cookbook guide "Classification with Claude" (published May 19, 2024) creates during setup. The guide imports `anthropic`, stores the model name `claude-haiku-5-5` in a `MODEL` constant, and passes the API key from the environment. Reading the key from the `ANTHROPIC_API_KEY` environment variable is the default, so the `api_key` argument can be omitted.

```python
import os
import anthropic

MODEL = "claude-haiku-5-5"
client = anthropic.Anthropic(
    # This is the default and can be omitted
    api_key=os.getenv("ANTHROPIC_API_KEY"),
)
```